Reviewing a draft goes more directly when the shaky parts are already marked, and a draft lands closer when Claude has a model to follow. In Claude Cowork, the marking comes from including "flag anything you're not confident about" in the prompt. The model to follow is an example the person likes, placed in the working folder, whose structure and voice Claude then matches.